**Keeping secrets out of `ant apply`**

To keep tokens from passing through `ant apply`, resources and credentials are handled in separate steps. First, one `ant apply` builds the agent, environment, memory stores, vault and deployment. Afterwards the Slack and GitHub credentials go into the vault, the vault is attached to the deployment, and the schedule is left paused. In the Daily brief quickstart for Claude Managed Agents, this sequence is carried out by `agents/setup.sh`, which is run once the environment file has been copied and filled with both tokens:

```bash
cp .env.example .env        # put the two tokens in it
agents/setup.sh
```